The Makefile `?=` operator sets a variable only if it is not already defined, and exported shell variables count as defined. LEARNINGS.md in Anthropic's archived riv2025-long-horizon-coding-agent-demo repository spells out the consequence: running

```bash
export AWS_REGION=<WRONG_REGION>
```

silently overrides `AWS_REGION ?= <TARGET_REGION>`, and all commands run against the wrong region. The project's Makefile also had `export AWS_REGION` at the top, which re-exports the possibly wrong value into every subprocess. LEARNINGS.md calls the combination a "sticky" leak that is extremely hard to diagnose.